A hobby-marketplace founder added a listing helper built on the Claude API. To catch abuse, he wrote a list of banned words by hand. It blocks innocent messages about kitchen knives and misses harmful requests that are phrased politely, and he would like something better without hunting for another vendor.

One of Anthropic's advanced safeguards for Claude API deployments is to use Claude itself for content moderation, meaning that Claude checks content and marks what is harmful. Anthropic's developer docs include a content moderation guide for this.

He can add the check as his own moderation layer in his application. It comes on top of the real-time safeguards that Anthropic runs on API inputs and outputs by default. Later he could move to the comprehensive tier, where prompts that Claude marks as harmful are flagged in an internal human review system.